# Briefing for Statement Publishers: What nav-tieout Checks and Returns

**What it is.** nav-tieout is a skill in the statement-auditor agent plugin, published in Anthropic's GitHub repository anthropics/financial-services at `plugins/agent-plugins/statement-auditor/skills/nav-tieout/SKILL.md`. It recomputes a limited partner's (LP's) capital account from the components of the fund's net asset value (NAV) pack and flags every statement line that doesn't agree.

**When to run it.** The skill is intended for the point before LP statements are distributed.

**What it checks beyond the individual lines.** Three further tests accompany the line-by-line comparison:

1. Ending capital on this statement should equal beginning capital on next period's draft. This check applies if that draft is available.
2. Adding up the ending capital of all LPs should give the fund NAV, within rounding.
3. The commitment, unfunded and recallable figures should agree to the commitment register.

**What comes back.** The publisher receives a pass/fail result per line, the recomputed values placed next to the statement values, and a list of flags.

**Who makes changes.** The skill's closing instruction to Claude is: "Do not edit the statement — the publisher acts on the flags after review." The statement is therefore left as it was generated, and acting on the flags falls to the publisher. The repository's README says of all its agents that they draft analyst work product for review by a qualified professional, and that every output is staged for human sign-off.